Home brewers want a search box that finds what their brewing assistant said about yeast three batches ago. The developer's indexer connects to the same feed that powers the chat window and collects nothing from earlier conversations.

Claude Managed Agents (beta) has separate endpoints for the two jobs. The Server-Sent Events stream, `GET /v1/sessions/{id}/events/stream`, gives live events from the moment of connection onward, which suits the chat window. A session's full history comes from the paginated list, `GET /v1/sessions/{id}/events`, so the indexer should read through its pages. The Python SDK exposes both:

```python
# live events, from connection onward
stream = client.beta.sessions.events.stream(session_id=session_id)

# full history
history = client.beta.sessions.events.list(session_id=session_id)
```

The list holds buffered events such as `agent.message`. The stream-only preview events `event_start` and `event_delta` never appear in it.